**Giving all Claude Code users one shared set of MCP servers**

An organization may want each of its Claude Code users to start with identical MCP servers, MCP being the Model Context Protocol. Claude Code supports this through a managed setting that lets the organization itself provide the servers to every user, starting on day one. Two kinds of server can be provided this way: HTTP and SSE. The setting that does this is named `managedMcpServers`.